The rollout plan for a hotel chain's review-reply tool has a single step, the edit below, followed by sending all live traffic to the new model.

```python
model = "claude-fable-5-1"  # Before
model = "claude-fable-5-2"  # After
```

The developer assumes capacity is settled, because an earlier switch from Claude Fable 5 to Claude Fable 5.1 needed no such planning. Those two models share one rate limit on Claude Platform, that is, one ceiling on how much traffic the account can send. Claude Fable 5.2 isn't part of that shared limit. It has its own, separate rate limit, so the headroom the tool enjoyed on Claude Fable 5.1 says nothing certain about the new model.

The plan needs a step between the Python edit and the cutover: check the rate limits for Claude Fable 5.2, then move production traffic.